**One MCP client for servers before and after a feature joins Core**

A Model Context Protocol (MCP) client may meet some servers that support revision R, where a former extension became core behavior, and others that do not. It cannot tell beforehand, because the revision is negotiated request by request. Continuing to advertise the extension identifier covers both cases: an older server falls back to the extension, and two peers on R get the core behavior without negotiating anything. Advertising ends once the peer drops every revision before R. This guidance belongs to SEP-3392, created 2026-09-25.